**Q: New to the Claude API here. I asked Claude Sonnet 5.5 for a really long piece and it got chopped off before the end. How do I get it to keep going?**

Add a new user turn asking it to go on. Wording such as "Continue exactly where you left off." does the job, and the same approach applies to Claude Opus 5.5, Claude Fable 5.1 and Claude Haiku 5.5.

You may come across older examples that end the request with the partial response as an assistant message, known as a prefill. Avoid that on these four models, which answer such a request with a 400 error; only the legacy Claude Haiku 4.5 accepts it. Raising `max_tokens` is also worth trying, since current models accept values up to 128K output tokens.